Wanting the people who run Claude in #security-eng to view analytics too, Ingrid added that permission to their existing role. Now the channel refuses to let her add or remove anyone and points her to the Roles page.

She edited a Claude Tag channel manager role (Enterprise plan). That role must stay as it was created: assigned to its channel, with **Claude Tag channel setup** as its only permission. Once its permissions are changed on the Roles page, the channel's **Add managers** list stops recognizing it and refuses to add or remove managers.

To recover, Ingrid sets the role's permissions back to exactly **Claude Tag channel setup**. The group and its members are kept. For analytics, or any other permission the managers need, she creates a separate role.